An engineering manager at an insurer wants concrete numbers before approving work on a long-running claims agent: how bad is it to let one conversation keep everything it ever fetched?

The Claude Cookbook's cost optimization notebook, published August 9, 2026, measured this on the Claude API with the Python SDK and an Opus model. One agent processed three claims in a single conversation with prompt caching on and no context management. On turn 2, a tool returned a 5,000-row claims ledger, and context jumped from 13,239 to 148,483 tokens. It never came back down: context stayed at about 149K to 154.5K tokens through turn 11, and the run cost $1.7945 in total. The same queue with context editing (beta), using a `clear_tool_uses` edit at a 150K-token trigger, cost $1.5722, which was 12% cheaper. The manager can use the unmanaged run as the baseline to beat.